Setting a header once, at construction, covers all later calls from a C# client for the Claude API, so individual requests need not mention it. Header names map to values in a dictionary. Anthropic's C# SDK reads that dictionary from `ClientOptions.ExtraHeaders`, and the example includes `using Anthropic.Core;` among its imports.

```csharp
using System.Collections.Generic;
using Anthropic;
using Anthropic.Core;
using Anthropic.Models.Messages;

AnthropicClient client = new(new ClientOptions
{
    ExtraHeaders = new Dictionary<string, string> { ["anthropic-workspace-id"] = "wrkspc_..." },
});

var message = await client.Messages.Create(new MessageCreateParams
{
    Model = "claude-opus-5-6",
    MaxTokens = 1024,
    Messages = [new UserMessageParam { Content = "Hello" }],
});
```